A resource that belongs to one workspace stays out of sight when the `ant` CLI for the Claude API is signed in to a different one, because the token from an interactive sign-in is scoped to a single workspace. That choice is made in the browser the first time you sign in under a profile, where `ant` stores a sign-in. If you belong to several Claude Console organizations, the organization choice comes first. To name the workspace on the command line and avoid the picker, add `--workspace-id` and an ID such as `wrkspc_01...` to `ant auth login`.